A product manager asks the legal team for a yes-or-no answer on whether a competitor copied their design. The paralegal running the first pass wonders what she will actually be able to hand to the supervising attorney.

The infringement-triage skill in the ip-legal plugin of Anthropic's claude-for-legal repository produces a flag list with direction. It sorts factors into three groups: those cutting toward the senior party (the one asserting the right), those cutting toward the accused, and those that are mixed. Claude is told never to conclude. In the skill's words, "If uncertain, flag — the attorney decides."

The triage memo is written to the matter folder or to the practice outputs folder, and a work-product header is applied according to the user's role. The product manager's yes-or-no answer has to come from the attorney who reviews that memo.